**First time using Claude's summarize-on-request feature. Is there a checklist of things that disappear from the conversation?**

Four kinds of content can't be carried by the summary in on-demand compaction (Messages API beta, `compact-2026-09-04`):

- images
- documents
- `container_upload` blocks
- fetched URLs

When any of these sit inside the messages you summarize, they are gone as soon as the `compaction` block replaces those messages. Claude receives the summary text where the messages used to be.

Suppose a user attached a contract draft and a screenshot early on, and plans to ask about both later. After compacting, re-upload them or restate the parts that matter. Do the same for anything else on the list that a later turn still needs.